How many orders shipped yesterday? A warehouse supervisor wants one quick SQL answer in a direct call, and sometimes a longer list of rows that arrives in pieces.

In the BigQuery REST API, as documented by the bigquery-api skill in claude-tag-plugins, the synchronous query call is `jobs.query`:

```
POST /projects/{p}/queries
{"query": "SELECT ...", "useLegacySql": false,
 "defaultDataset": {"projectId": "p", "datasetId": "d"}}
```

The body can also carry `timeoutMs`, `maxResults`, `dryRun`, `parameterMode`, `queryParameters` and `labels`.

For the longer list, a second call does the fetching and paging. `jobs.getQueryResults` is `GET /projects/{p}/queries/{jobId}`, and its parameters are `location`, `maxResults`, `pageToken`, `startIndex` and `timeoutMs`. The supervisor starts the query with the `POST` and reads its results with the `GET`.